**Capturing a shared screen as raw data in a Zoom meeting**

Shared-screen content can be captured as raw data apart from a participant's camera feed, and no new callback is needed for it. The Zoom plugin's Windows Meeting SDK guide, in anthropics/knowledge-work-plugins, explains that `IZoomSDKRendererDelegate::onRawDataFrameReceived()` handles these frames just as it handles video, except that what arrives is share content instead of camera video. What changes is the subscription, which names the data type `RAW_DATA_TYPE_SHARE`:

```cpp
videoHelper->subscribe(userId, RAW_DATA_TYPE_SHARE);
```